The `cma-server-upstream` Secret holds the model gateway key on a Kubernetes install of self-hosted Claude Managed Agents. It has another name if the server values file has `earlierNames: true`. Store the key under the name that `env` gives in `inference.credentials`, such as `LLM_GATEWAY_KEY`. Do so before `helm install` or `helm upgrade`, because a new server pod doesn't start while the Secret lacks the key. The name takes capital letters, digits and underscores. The chart refuses a name that it or the server uses for something else, such as `HTTPS_PROXY`.